Volunteering for a cycling club, Bartholomew is building a Python MCP (Model Context Protocol) tool that registers members. He wants names of sensible length, email addresses in a plausible shape, ages within a range, and some inputs left optional.

The example Pydantic input models in the Python MCP Server Implementation Guide, from Anthropic's mcp-builder skill, declare each parameter with `Field`, giving a `description` and constraints:

```python
name: str = Field(..., description="User's full name", min_length=1, max_length=100)
email: str = Field(..., description="User's email address", pattern=r'^[\w\.-]+@[\w\.-]+\.\w+$')
age: int = Field(..., description="User's age", ge=0, le=150)
param2: Optional[int] = Field(default=None, description="Optional integer parameter with constraints", ge=0, le=1000)
tags: Optional[List[str]] = Field(default_factory=list, description="List of tags to apply", max_items=10)
```

Strings take `min_length`, `max_length` or a regex `pattern`, integers take `ge` and `le`, and lists take `max_items`. `Field(...)` marks a parameter without a default, while the Optional ones use `default=None` or `default_factory=list`.